**Do I need a special scope to create sessions over cURL?**

*Our platform admin is configuring Workload Identity Federation and asked which scope I want. I only plan to create Claude Managed Agents sessions with file references in `metadata`, using cURL. What do I tell her?*

Ask for `workspace:developer`. That is the default scope in Workload Identity Federation, the mechanism that lets a workload trade its identity token for a Claude API access token, so she can keep the default. After setup, exchange your workload's identity token for an access token and let the cURL request read it from `ANTHROPIC_AUTH_TOKEN`. Set that variable only in the shell where you run cURL, because it takes precedence over your federation settings. Managed Agents is in beta and uses the header `managed-agents-2026-04-01`.